Before launching an assistant that answers questions about a 100,000-token software handbook, a founder wants to know what storing the handbook for reuse will cost on Claude Opus 5.6. She has assumed that the first call is billed as ordinary input.

With prompt caching, writing to the cache costs more than base input. A write with the 5-minute lifetime is 1.25 times the base input price, and a write with the 1-hour lifetime is 2 times. Per million tokens (MTok), Claude Opus 5.6 costs $4 for base input, $5 for 5-minute writes, $8 for 1-hour writes, $0.20 for cache hits and $20 for output. Her handbook therefore costs $0.40 uncached, $0.50 to write for 5 minutes, $0.80 to write for an hour and $0.02 per hit. The multipliers stack with other pricing modifiers such as the Batch API discount, long context pricing and data residency.